Finished and fully successful are separate conditions for a batch of asynchronously processed Claude API requests. A pipeline that treats completion as success can miss failed requests sitting inside the batch. With the Message Batches API in the Anthropic Python SDK, completion is `batch.processing_status == "ended"`, the failure total is `batch.request_counts.errored`, the success total is `batch.request_counts.succeeded`, and the outcome of any one request is its result's type.

```python
# batch came from client.messages.batches.retrieve(message_batch.id)
if batch.request_counts.errored > 0:
    for result in client.messages.batches.results(message_batch.id):
        if result.result.type == "errored":
            print(result.custom_id)
```